**Coming from TypeScript, I went hunting for something like `parsed_output` after sending a raw JSON schema from C#. How am I supposed to read Claude's result there?**

With a raw schema sent through `client.Messages.Create(...)` in the Claude C# SDK, you parse the result yourself. Structured outputs put the schema-conforming JSON in a text content block of the response. Unwrap each block with `block.Value`, filter to `TextBlock`, take the first one, and deserialize its `Text` with `System.Text.Json`:

```csharp
if (response.Content.Select(block => block.Value).OfType<TextBlock>().FirstOrDefault() is { } textBlock)
{
    var contact = JsonSerializer.Deserialize<JsonElement>(textBlock.Text);
    Console.WriteLine(contact);
}
```

The `is { } textBlock` pattern skips the body when no text block is found. For a contact-extraction schema, the printed `JsonElement` looks like this:

```json
{"name":"John Smith","email":"john@example.com","plan_interest":"Enterprise","demo_requested":true}
```